**`low` and `medium` effort in Claude Code**

`low` and `medium` are the two lightest effort levels, the setting that governs how much Claude reasons in Claude Code. `low` fits quick exchanges in which you review each result, such as brainstorming, a first sketch, or a small change like a rename. `medium` has two uses. On Opus and Sonnet models that default to it, it covers day-to-day engineering with a clear scope, such as implementing a new feature. On models with a higher default, it serves cost-sensitive work that can give up some intelligence.